**What the MCP Inspector stores after importing from a Server Card**

Importing a remote MCP server from its Server Card, a web client feature since Inspector 2.21.0, produces no special kind of entry. The result is a regular Streamable HTTP or SSE server with a URL and headers, and no copy of the card's JSON is kept. The Inspector does remember the card's origin, which lets it locate the card later. That location is written to the `serverCard` field of the catalog, the file that lists the Inspector's servers.